The hiring-screener skill in Anthropic's Small Business plugin sums up the timing of candidate declines in the phrase "Fast beats gentle." A decline is the message telling a job applicant that they were not chosen. The skill argues that two weeks of silence costs the business owner far more goodwill than a clear no on day three. Its instruction is therefore to send declines as soon as the decision is real.